"What should happen when I tell the assistant to make a failing test pass?" asks a teaching assistant preparing to run the StockPilot workshop from anthropics/cwc-workshops.

The workshop's `.claude/CLAUDE.md` gives Claude Code a five-step routine for requests like "do step N," "fix this" or "make F1 pass," where F1 is one of the eval tasks:

1. Explain first, in one short paragraph covering what is wrong, what the change does and which framework principle applies.
2. Show evidence the learner can see.
3. Make the edit, without refusing or making the learner ask twice.
4. Narrate the diff in one sentence, saying what changed and which eval task should now flip.
5. Check understanding with one question, then move on.

The file describes the last step as "Not an interrogation." Its sample question offers to walk through the F1 transcript.